Every quarter, a founder cuts the same modest features because nobody can prove they would pay off. He wonders whether another company's technical leader has found a way to ship them.

Piers MacDonald, CTO at Orderful, spoke to this in the Claude Tag guide for startups (November 13, 2026). Orderful is an EDI platform connecting companies with their trading partners, and Claude Tag is Claude added to a Slack channel, where teams assign it tasks.

"Something that took weeks or months before just took a Slack conversation," MacDonald said. "Light features with hard-to-prove value used to get stuck in the backlog. Now they have a way out."

At Orderful, the way out was a Slack thread. A PM tagged Claude about a backlogged document type, the 753, and Claude opened a draft pull request. It was in production about two days after the exchange.